**Do browser actions have to wait until Claude finishes its whole response? I'd like them to begin sooner.**

They can start early. On the tool runner, the SDK helper that runs the agentic loop, set `run_tools_eagerly=True` together with `stream=True` in Python, or `runToolsEagerly: true` with `stream: true` in TypeScript. A call to the browser toolset (beta) can then begin before the response ends.

```typescript
const runner = client.beta.messages.toolRunner({
  model: "claude-opus-5-6",
  max_tokens: 1024,
  tools: [browser],
  messages: [{ role: "user", content: "Open example.com and tell me the page heading." }],
  stream: true,
  runToolsEagerly: true
});
for await (const stream of runner) {
  console.log(await stream.finalMessage());
}
```

`browser` is your toolset instance. A streaming runner yields streams, so Python code loops with `for stream in runner:` and reads each one using `stream.get_final_message()`.